A freight company runs its dispatch tools on a cluster that pulls containers only from the company's own image store. The platform engineer wants Claude to reach those tools, but the images she needs are published at public addresses.

The MCP tunnel stack in Claude Enterprise can run from a private registry, and the move has three steps in a fixed order. First, she verifies the release at the public addresses, before anything is copied. Second, she copies the release by digest, using a tool that keeps the digest intact; `crane copy` is one such tool. Third, she points her Helm or Docker Compose deployment at the copies.

The copying recurs. Ahead of every upgrade of the tunnel stack, she copies the new images into her registry.